Projects that pull a constant out of the agent toolset module should search for `READ_MAX_BYTES` when they move from 0.x to 1.x of the `anthropic` Python SDK. Each hit is a breakage, because 1.x no longer has that name. The module path stays `anthropic.lib.tools.agent_toolset`, and the change is a pure rename to `DEFAULT_MAX_FILE_BYTES`.

```python
from anthropic.lib.tools.agent_toolset import DEFAULT_MAX_FILE_BYTES
```